**No background code in a session that began in another permission mode**

Sessions that first started in a mode such as Manual or `acceptEdits`, rather than auto or `bypassPermissions`, can leave Claude waiting for its JavaScript in Claude Code's experimental Code Mode. On v2.1.331 and later, the waiting can continue if you resume that session, so a new one is needed. This route requires that you have access to auto mode. If you do, exit, make sure Code Mode is on, and start over with `claude --permission-mode auto`.